**Can Claude Code work on the bugs sitting in Sentry?**

*Our errors get logged in Sentry, and I'm tired of pasting them into the terminal by hand. Is there a connector?*

Yes, the one to look at is sentry-mcp. It is a Model Context Protocol (MCP) server, meaning a program that connects Claude Code to an outside service, and it lets Claude automatically discover and fix bugs logged in Sentry. Claude Code has an MCP client built in, so you register the server from the command line using the pattern `claude mcp add [server-name] [command-to-start-server]`, and Claude Code connects to it at startup. In a workflow with several servers, the Sentry server's role is to fetch production error details.